**We keep finding new eval cases mid-iteration, and a couple of existing ones turned out to be wrong. How do we keep our agent's scores comparable?**

Version the eval set and lock it. Anthropic's forward deployed engineering (FDE) playbook advises hillclimbing, meaning iteratively refining the agent's instructions to raise its score, against a frozen version. New cases go into the next version.

Wrong cases do sometimes need to be removed or corrected, especially when the set is small. When a team makes such a change, the playbook says to account for it before comparing two agent runs. Doing so ensures that a shift in score reflects a change in agent performance and not a change in the eval set.